**Before my agent can find out what a Countersignatory task costs, I assume I have to sign up and get an API key, and probably pay something for the quote?**

Neither is required. On Countersignatory, the Claude marketplace plugin for buying a human's approval, verification or judgment, no account or key is needed to quote or to order. The tool that prices a task is `countersignatory_quote`, and it is free and read-only, so calling it returns a price without creating an order. Ordering is a separate step handled by `countersignatory_place_order`, which also works without an account or key. That tool creates the order unpaid and hands back the ways to pay, so money only enters after the quote and the order have been made.